**Q: I'm new to Claude Code. Where do I write down our incident runbook so Claude follows our process and not a generic one?**

Write it as a skill. In Claude Code, a skill is a procedure or a piece of team knowledge saved at `.claude/skills/<name>/SKILL.md`, where `<name>` is the skill's folder name. Skills suit knowledge that a model can't have however capable it is at engineering: what your incident runbook says, how your team does a release, or how you want API docs written.

Apply the same test that you would apply to `CLAUDE.md`, the instruction file loaded into every session. Only write down what Claude can't find on its own, and leave out anything it can learn by reading the repo.